A venture associate opens every Monday meeting with one slide on who raised money in fintech and biotech, and she has been assembling it by hand. The funding-digest skill, titled "Weekly Deal Flow Digest", is written for this job. It belongs to the partner-built S&P Global plugin in Anthropic's GitHub repository anthropics/financial-services, at `plugins/partner-built/spglobal/skills/funding-digest/SKILL.md`. A skill here is a file of instructions that an AI model follows for one kind of task.

Using S&P Global Capital IQ data, the skill generates a single-slide PowerPoint (PPTX) that summarizes key takeaways from recent funding rounds and notable capital markets activity across the sectors or companies a user watches. She can ask, "Give me a deal flow digest for this week." The plugin's README says its skills are provided as-is and that outputs should always be verified for correctness.